**When the `efs-2026-10-01` beta header needs no code**

A developer scripting bucket registration in Go, Java, PHP, Ruby or Rust does not have to write the authentication, version or beta headers by hand for External Storage calls. An External Storage is the Admin API record that Anthropic keeps of a customer's bucket under Enterprise Frontier Safeguards, a beta offering. On those calls the Anthropic SDK supplies three things: the credential, `anthropic-version`, and `anthropic-beta: efs-2026-10-01`. Only the first two are automatic on workspace calls that set `inference_data_privacy`.